**A coworker told me every session in the Claude Compliance API is kept for six years. Can I rely on that?**

Not for everything. Six years is the default for local sessions, meaning those that run on users' machines in a Claude Enterprise organization. If your organization has set a finite custom conversation retention period, that period applies to local sessions instead. In organizations with HIPAA readiness enabled, the period is 30 days.

Remote sessions, the cloud-side family, have no default retention period. Anthropic holds the data for both local and remote sessions. OpenTelemetry logging for Cowork and Claude Code is separate again: that data lives on your own infrastructure and follows your own policies.